**Q: I typed a model ID on the "Enter model name" screen in Outlook and it connected. That proves the model is good, right?**

It doesn't. In the Claude for M365 add-in, a model that Outlook doesn't support, such as Claude Sonnet 4.6, is enough to connect, so a successful connection doesn't show that Claude for Outlook will work.

The ID you enter must pass two tests: Outlook supports the model, and your organization's LLM gateway serves it. Outlook supports Claude Opus models at version 4.7 or later and Claude Sonnet models at version 5 or later. The example that Outlook shows on the "Enter model name" screen is a supported model, though your gateway still has to serve that model for it to work.